Setting where Claude Platform keeps a workspace's data at rest requires making a new workspace, because the choice is available only at creation. In the Claude Console, start from the Workspaces page at `platform.claude.com/settings/workspaces`. The **Create workspace** button there leads to the page at `platform.claude.com/settings/workspaces/new`. Enter a name, check the storage geography (currently only `"us"`), and submit with **Create workspace**. The field to check before submitting is labeled **Workspace geo**.